**What Claude Code's hidden-credentials list leaves out**

The default hidden-credentials list of Claude Code's Bash sandbox (macOS, Linux, and WSL2, v2.1.341 or later) does not cover every secret. Credentials for npm, the GitHub CLI, Git over HTTPS, Docker, and Kubernetes stay readable to sandboxed shell commands, because everyday commands use them. The list also omits environment variables, the macOS Keychain, API keys saved in `~/.claude.json`, and credentials stored in other locations. On WSL2, it omits credentials in your Windows profile too. Add your own entry to protect another file or an environment variable.